# How to remove a Slack channel from Claude Tag with curl

These steps use Remove Slack Channel, a beta organization endpoint of the Claude API. The data that it deletes cannot be restored.

**1. Get the channel's identifier.** The `id` path parameter is a string that starts with `slch_`. Put it in the shell variable `ID`.

**2. Turn the channel off.** Read the channel with `include_inherited=true` and look at `enabled`. As long as that resolved value is `true`, the removal is refused with HTTP 400 and `error.details.error_code` set to `slack_channel_enabled`. Set `enabled` to `false` on the channel before continuing. The check exists so that a channel in use is not removed by mistake.

**3. Send the request.**

```bash
curl https://api.anthropic.com/v1/organizations/claude_tag/slack_channels/$ID \
    -X DELETE \
    -H 'anthropic-version: 2026-10-21' \
    -H 'anthropic-beta: experimental-claude-tag-2026-10-21' \
    -H "Authorization: Bearer $ANTHROPIC_API_KEY"
```

The API key travels as a bearer token. The `anthropic-version` and `anthropic-beta` headers are both optional for this endpoint.

**4. Check the confirmation.** A 200 response carries a `BetaClaudeTagDeletedSlackChannel` object:

```json
{
  "id": "id",
  "slack_channel_id": "slack_channel_id",
  "type": "slack_channel_deleted"
}
```

The `type` is `"slack_channel_deleted"`, and `slack_channel_id` holds the `slch_` identifier of the channel that was removed. Read the identifier from `slack_channel_id`. The `id` field always holds the same value but is deprecated.